# Design note: treating Claude Code subagent reports as untrusted input

## Problem

A Claude Code subagent works in its own context, where it may open files, fetch web pages, or read command output that the user has never reviewed. Any of that material can hold instructions directed at the main conversation, and those instructions can travel back in the subagent's final report.

## What Claude Code does

1. **It scans the report first.** Before Claude reads a final report, Claude Code checks it. The scan may insert backslashes or prepend a marker line, but it never drops or rephrases text.
2. **It labels where the report came from.** A report returned as the subagent's result carries a header identifying it as subagent output. According to that header, instructions or claims of approval in the report belong to the subagent and have no authority from the user. For a background subagent, one that runs while you continue working, the report is delivered in a completion notification flagged as an automated event, not a user message.
3. **It keeps enforcement in place.** A tool call that Claude makes because of a report is still subject to the session's permission checks and sandboxing. The scan doesn't alter what such an instruction can accomplish.

## What remains the designer's job

The scan does not decide whether content is malicious, and it is no substitute for restricting what a subagent can reach. Narrow the subagent's access when you define it, for example through its `tools` list or `disallowedTools`.

Limiting tools is itself one of the reasons to prefer a subagent over the main conversation. The others are verbose output that the main context doesn't need, and self-contained work that can come back as a summary.